Dana is reviving a tutoring chatbot that a former colleague built in late 2023. She wants replies from Claude to appear on the student's screen bit by bit as they are produced, and a tutorial tells her to use the Messages endpoint. The project's lock file holds version 0.7.0 of the Anthropic Python SDK, and nothing in it matches the tutorial.

The Messages endpoint came to the Anthropic Python SDK in version 0.8.0, released on 2023-12-19, and that same release added streaming helpers, which are utilities for handling a response as it arrives in pieces. Version 0.7.0 has neither. Dana has reason to go further than 0.8.0: Messages became generally available in 0.16.0 (2024-02-13), Messages streaming was refactored to an event iterator structure in 0.27.0, and 0.28.0 removed the old `event_handler` API (both 2024-05-30).